**FAQ: stop reasons in a streaming chat interface built on the Claude Messages API**

*Why does my interface log `null` as the stop reason for every reply?*

It is probably reading the first event. `stop_reason`, the field that says why Claude stopped generating, is `null` in `message_start`, the event that opens a stream. The value arrives in the `message_delta` event, and no other event type carries it.

*How do I pick it up with the Anthropic Python SDK?*

Filter on the event type, read `event.delta.stop_reason`, and confirm that it holds a value before you act on it:

```python
client = anthropic.Anthropic()

with client.messages.stream(
    model="claude-opus-5-6",
    max_tokens=1024,
    messages=[{"role": "user", "content": "Suggest a name for a bakery."}],
) as stream:
    for event in stream:
        if event.type == "message_delta":
            stop_reason = event.delta.stop_reason
            if stop_reason:
                print(f"Finished because: {stop_reason}")
```

*Can I drop streaming and make a single call instead?*

That depends on your output limit. Once `max_tokens` goes above roughly 21k, the Python SDK requires streaming. A non-streaming call that wants a very long answer stays below that line, for example with `max_tokens=20000`.

*The stream ended with `refusal`. Is that the end of the request?*

A `refusal` stop reason means that Claude declined to respond. Read `stop_details`, then retry the request on a fallback model, meaning a second model that receives the refused request. The retry can run server-side, or you can write it in your own client. Requests that enable Resumable Messages, a beta feature in which one turn can span several requests, follow that feature's steps for `refusal` instead.